**Installation by plugin: location and precedence (Enterprise Admin Console)**

The **Installation by plugin** tables set per-group install levels for single plugins in Claude Desktop 3P. They appear under a permission policy's **Plugin marketplaces** while **Also include the organization’s marketplaces** is selected, one for each organization-wide marketplace that the policy doesn't list itself. If the tables of a user's groups set different levels for a plugin, the first of these applies: **Required**, **Added by default**, **Available**, **Not available**. Every device needs Claude Desktop 20.3155.0 or later beforehand.